**Q: Two oddities in my Claude Code Desktop WSL session: I can't type in the file pane, and the + menu only says "Add image." Are these bugs?**

Both are known limits that can appear in a WSL session, meaning a Code tab session that Claude Code Desktop on Windows runs inside a WSL 2 distribution.

For editing, the file pane may be view-only. When it is, describe the change and ask Claude to edit the file for you.

For attachments, check the label in the **+** menu. If it reads **Add image** where you'd expect **Add files or photos**, images are the only thing you can attach in that session.